**`api_keys.update("apikey_...", ...)` in the Anthropic Python SDK**

`api_keys.update`, under `client.beta.organization`, is the Claude Admin API call for changing an existing API key, which is identified by its `apikey_...` ID as the first argument. Passing `status="inactive"` deactivates that key. Passing `name` gives it a new name. The example below makes both changes in a single request.

```python
client.beta.organization.api_keys.update(
    "apikey_...", status="inactive", name="New Key Name"
)
```